# Pillow and the MIT-CMU License in anthropics/skills

Anthropic's GitHub repository anthropics/skills holds skills, which are folders of instructions, scripts and resources that Claude loads dynamically for specialized tasks. Its THIRD_PARTY_NOTICES.md file gives attribution notices for third-party software that may be contained in portions of the product. One entry covers Pillow 11.3.0, which is licensed under the MIT-CMU License (HPND).

Three copyright lines accompany Pillow. Secret Labs AB holds copyright for 1997-2011, Fredrik Lundh and contributors hold it for 1995-2011, and Jeffrey A. Clark and contributors hold it for 2010.

The license, which the notices file reproduces, grants permission to use, copy, modify and distribute the software and its documentation "for any purpose and without fee." That grant depends on three conditions. The copyright notice must appear in all copies. Supporting documentation must carry both the copyright notice and the permission notice. Finally, the name of Secret Labs AB or the author may not be used in advertising or publicity about distribution of the software unless specific, written prior permission has been given.

A disclaimer follows the grant. Secret Labs AB and the author disclaim all warranties with regard to the software, including all implied warranties of merchantability and fitness. The text also says that they are in no event liable for special, indirect or consequential damages, or for any damages resulting from loss of use, data or profits, arising out of or in connection with the use or performance of the software.